Priya is building a scheduling assistant for a dental clinic. She has already written Python functions that look up open appointment slots, but when she calls Claude through the Claude API, Claude only answers with text. Her request never mentions that those functions exist.

What she needs is tool use in the Claude API. Claude learns which functions it can call from the `tools` parameter of `client.messages.create()`. That parameter takes a list of JSON schemas, and those schemas describe the functions available to Claude. Priya writes a schema for her slot-lookup function and passes it in the list:

```python
response = client.messages.create(
    model=model,
    max_tokens=1000,
    messages=messages,
    tools=[find_open_slots_schema],
)
```

Here `find_open_slots_schema` is her JSON schema. As she adds more functions, their schemas go into the same `tools` list.